Editing `settings.json` isn't how you change a Claude project's goal, instructions, or other options. Those are changed at claude.ai/code or in the desktop app, and they save as you change them, though a text field such as the goal keeps **Save changes** and **Discard** on screen until you move out of it. The gear in the project header, or **Settings** in the project's sidebar menu, opens the place for these edits: **Project settings**. Projects are in public beta on Pro, Max, Ultra, Team, and Enterprise plans.